If an internal server has enough tools to return them across three pages, all three pages get declared as `custom` tools on the Claude Managed Agents (beta) agent, and the self-hosted sandbox worker lists all three as well. Stopping after page one on either side breaks the required match between what the agent declares and what the worker lists. Check for this whenever the Model Context Protocol (MCP) server you are wrapping paginates its tool list.